Programmatic tool calling (PTC) is a Claude API feature that lets Claude compose several tool calls into one script. Standard tool use needs a round trip through Claude's context for each call, and PTC replaces that sequence with code. Claude writes code that invokes the tools as functions. The script runs in the code execution container, which is the Anthropic-hosted sandbox of the code execution tool.